**Is there a way to check whether a Claude model reads PDFs before sending one?**

There is. Every model returned by the Claude API's beta List Models endpoint (`GET /v1/models`) has a `capabilities` object that maps capability names to support details, each with a `supported` boolean. For PDFs, check `capabilities.pdf_input.supported`, which says whether the model accepts PDF content blocks.

Other entries work the same way: `image_input` covers image content blocks, `batch` covers the Batch API, `citations` covers citation generation, and `structured_outputs` covers structured output, JSON mode and strict tool schemas.

Keys are always present for all known capabilities, so test the `supported` value instead of testing whether a key exists. The `capabilities` object as a whole can be `null`, so guard against that first.

```json
"batch": {
  "supported": true
}
```